A portfolio manager types, "Summarize the most recent filing for this company." The request is ambiguous, since the newest annual report and the newest quarterly report can carry different dates.

The `edgartools-sec-data` skill from the Research Desk workshop in anthropics/cwc-workshops settles it with a rule: when asked for "the most recent filing", the agent picks whichever of the latest 10-K and the latest 10-Q is more recent. With the `edgartools` Python package, it fetches both and looks at their dates:

```python
from edgar import Company

company = Company("NVDA")
latest_10k = company.get_filings(form="10-K").latest()
latest_10q = company.get_filings(form="10-Q").latest()
latest_10k.filing_date, latest_10q.filing_date
```

The skill adds a caveat for companies on the manager's list that are foreign private issuers: they file a 20-F instead of a 10-K.